Dozens of lines changed between two quarters at a regional hospital supplier, and the accounting manager cannot chase all of them. He needs a rule for deciding which differences are big enough to look into.

The financial-statements skill in Anthropic's finance plugin calls such a difference a "material" variance, meaning one that requires investigation, and lists four common approaches to defining it. A fixed dollar threshold flags variances exceeding a set amount, such as $50K or $100K. A percentage threshold flags those exceeding a set percentage, such as 10% or 15%. The combined approach flags a variance when either the dollar or the percentage threshold is exceeded. The scaled approach sets different thresholds for different line items based on their size and volatility.

Under a combined test of $100K or 10%, a $120K swing of only 3% would be flagged, because exceeding one threshold is enough.